Someone looking at a screen while a Claude API response is produced feels a wait that differs from the total time of the request. One change cuts that felt wait more than it cuts the total, by letting the response appear as it arrives. An unattended caller has no viewer to benefit, so the change is not raised for it. The change is streaming, and like any latency change it counts as a win only after the project's eval and a measurement confirm it.